# Scenario: consolidating cloud accounts under one organization

A retailer has two organizations, North and Central. Hana wants Central to hold the links for all of the company's AWS accounts. She works in Anthropic's Verification Portal, where admins link AWS accounts, Google Cloud projects and Azure subscriptions.

Her first obstacle is "Admin access needed". She confirms that she's signed in to Central, the organization she wants to link from. Holding a role that can link accounts, she clicks **Try again** and gets through. Without that role, she would have asked a colleague who has it. A different message, "You have view-only access here", would have sent her to an admin of all the organizations linked to hers in the portal, or to Anthropic support.

The next account returns "This account is already linked somewhere else". Hana doesn't retry, because an account can be linked in only one place at a time. She checks the company's other organization and finds that North holds the link. Moving it takes the account team or Anthropic support, so she sends them a request.

Several accounts later, the portal says "Account limit reached". Each organization has a maximum per cloud, and Central has hit it on AWS, the cloud she selected. Linking more means contacting the account team or Anthropic support.

A colleague then meets that limit message in another setting: on clicking **Next** while granting access again to an account that Central had already linked. He contacts Anthropic support and states that the account is already linked.